**Q: I've managed engineers for years. I heard Anthropic has Claude agents splitting up codebase upkeep and even lists them on team rosters alongside people. True?**

That matches Anthropic's account in "Building effective human-agent teams" (June 24, 2026). The article describes Claude agents sharing the day-to-day maintenance of a codebase: triaging feedback, planning, writing code, reviewing changes and reporting status. Each agent owns a clear task and works on its own schedule, while people set the goals and review the output. As for rosters, Anthropic says one of its engineering teams started creating them to help codify human and agent roles, because doing so made driving their work much easier and more concrete.